The `.budget(...)` setting on the Rust SDK's `SessionCreateParams` gives a Claude Managed Agents (beta) session its spending cap, and it has to be in place when the session is created. A session that already exists cannot have a budget added to it, so the cap belongs in the params sent to `sessions().create`.

```rust
let cap = BetaMonetaryAmount::builder().amount("2500").currency(BetaCurrency::Usd).build(); // $25.00
let params = SessionCreateParams::builder()
    .agent(&agent_id)
    .environment_id(&environment_id)
    .build()
    .budget(BetaManagedAgentsBudget::limit(cap));
let session = client.beta().sessions().create(params).await?;
```